The maintainer of a chess-commentary bot reviews every dependency diff by hand. In a non-major update of the `anthropic` Ruby gem, she sees that several type signature files have changed, and she wonders whether the release was numbered incorrectly.

It was numbered as the package intends. The Anthropic Ruby SDK follows SemVer (semantic versioning) conventions, and it considers improvements to its `*.rbi` and `*.rbs` type definitions to be non-breaking changes. These files describe the SDK's types, with RBI being the format that Sorbet reads, and they are non-runtime files. An improvement to them therefore doesn't call for a new major version of the gem.

For the chess bot, this means that improved `*.rbi` or `*.rbs` definitions can arrive in a release that keeps the same major version, and their presence alone isn't a sign of a breaking change.